The mcp-builder skill's Python MCP Server Implementation Guide, published by Anthropic, advises putting the service context into the name of each MCP (Model Context Protocol) tool so that names do not overlap. It gives three replacements: "slack_send_message" instead of just "send_message", "github_create_issue" instead of just "create_issue", and "asana_list_tasks" instead of just "list_tasks".